Open a fresh terminal after setting your Claude Developer API key in an earlier one, and the earlier setting does not carry over, because the basic command affects just the shell session it ran in. Making the key available in all new shells takes separate setup, and so does Windows. For the session you are in now, the command that sets the `ANTHROPIC_API_KEY` variable is:

```bash
export ANTHROPIC_API_KEY="sk-ant-..."
```